**Worked example: Tribe AI's overnight prototype for a Fortune 100 retailer**

Tribe AI builds AI products for large companies and is an Anthropic partner. In Anthropic's case study, CEO Jaclyn Rice Nelson walked through one engagement.

1. **The request.** A global consumer brand came to Anthropic with a flagship use case. It was customer-facing, high priority and backed by senior leadership.
2. **The requirements.** After meeting Anthropic's sales team, Tribe went to a two-day on-site and spent the first day going deep into what the customer needed.
3. **The build.** That night Tribe used Claude to produce a fully functioning prototype. Nelson said it was exactly what the customer had imagined in their own words but had never seen brought to life.
4. **The start.** Project kickoff came within two months of the first conversation.

CTO Pooja Brown's general remarks about Tribe's methods give background, although she was not describing this retailer. She said Tribe sells outcomes, not AI. Instead of automating small pieces with Claude, it wants to change a customer's entire development lifecycle, which she framed as running from the end of a meeting to that meeting's outcome shipped to production.

Brown also described what Tribe carries into each new account: patterns, tooling and lessons from earlier work. For that reason, she said, "we're not starting from zero. We're already starting from 60."

Staffing had sped up as well. The interval from an engineer's joining to a first pull request used to be three to four months. Brown said new engineers were producing code changes in less than five days, because frontier models like Claude provided the tools and access needed to give them the right context.